**Q: The Enterprise Frontier Safeguards card in the Verification Portal says nothing about customers. Accept now and fix it later?**

Sort it out before accepting. If your company wants to offer Enterprise Frontier Safeguards (EFS) to customers on Claude Platform, the card under **Programs** should mention your customers. When it doesn't, choose **Customer use** when the portal asks, and do so ahead of accepting the terms. Make the choice deliberately, because you can't switch back from **Customer use** yourself. If the portal never offers that option, stop the setup and ask your account team.